Playground and other Claude Console activity, along with Claude Managed Agents sessions, can escape a monthly cap placed on the default workspace: the cap might neither count that usage nor stop it. The same is true of Claude Code or Claude Desktop when a member has signed in with a Claude Console account and works in the default workspace. The control that does cover every one of these kinds of usage is the organization's spend limit.